**A session request that worked on cloud returns 400 after moving to your own sandbox**

Switching a Claude Managed Agents (beta) session from a `cloud` environment to a `self_hosted` one can break a request that attaches files or a GitHub repository. The API answers with status 400 and the text "Environment env_... is a self-hosted environment. `resources` are not supported with self-hosted environments." The cause is a `file` or `github_repository` entry among the session's resources, since both types are refused there. The single resource type that self-hosted environments take is `memory_store`.